Encryption key events are notifications that a Claude API organization can receive through organization webhooks (beta). They concern customer-managed encryption keys (CMEK), the keys that customers hold in their own key management service. One event can arrive after someone disables a key or removes Anthropic's access to it. Another arrives when the key works again. Some cases send no event at all.